A freelance web developer is on a train with only her phone when a client forwards a stack trace, the report showing where in the code a failure happened. She wants a first idea of the cause without installing anything.

Anthropic's article "Fix software bugs faster with Claude" (October 28, 2025) recommends Claude.ai for this kind of moment. It calls Claude.ai ideal for quick error analysis, hypothesis generation and understanding stack traces. The tool suits her because the article describes it as a free web interface, accessible from any browser, desktop or mobile device, with no setup required.

She opens Claude.ai on her phone, pastes the stack trace and describes the symptoms. The article suggests asking for "probable root causes ranked by likelihood," which gives her an ordered list of hypotheses to check once she is back at her laptop.